**Q: A teammate attached a Bundle to a group DM. Through the Claude Tag API, can I take it off, or change anything else there?**

You can take it off. For a Slack group direct message, the Claude Tag API (beta, Claude Enterprise organizations only) allows detaching a Claude Tag Bundle that a person attached. Other changes return `400`:

- A setup request for one that isn't set up
- Settings sent in a setup request or an update
- Attaching a Bundle
- Removing it

So a Bundle that you detach can't be attached again through the API. A setup request with no settings object, for a group direct message that's already set up, returns `200`, as for a read.